While reading traffic logs for a warehouse labeling tool written in C#, a developer notices that the gaps between repeated attempts to Claude differ from one failure to the next. He wonders what decides whether a failed call is sent again and how long the pause lasts.

Two response headers steer the retry logic of the Anthropic C# SDK. The first is `x-should-retry`, whose value is `true` or `false`. When a Claude API response carries it, the SDK obeys that header instead of the status code, so the status alone doesn't explain every retry decision in his logs.

The second is `retry-after`. Between attempts, the SDK waits for as long as that header says, or it uses a short exponential backoff, meaning a pause that grows with each attempt. His labeling code doesn't need to parse either header for the SDK's retries to respect them.